Before writing any application code, Hollis, a site reliability engineer, likes to try a call by hand in the terminal. He knows his organization's UUID and one role's ID, and he wants to see what comes back when he asks about that role.

The Get Compliance Role endpoint of the Claude API can be called with plain curl. Hollis sets three shell variables: `ORG_UUID` for the organization UUID, `ROLE_ID` for the role's tagged ID (a prefixed value like `rbac_role_abc123`), and `ANTHROPIC_COMPLIANCE_API_KEY` for his compliance API key. Then he runs:

```bash
curl https://api.anthropic.com/v1/compliance/organizations/$ORG_UUID/roles/$ROLE_ID \
    -H 'anthropic-version: 2026-10-21' \
    -H "Authorization: Bearer $ANTHROPIC_COMPLIANCE_API_KEY"
```

The endpoint uses GET, which curl sends by default. One header names the API version and the other carries the key as a bearer token. On success, the terminal prints the role as JSON.